**I'm told the VillageSQL extension builder writes the docs too, even the known limitations. True?**

That is correct. The vsql-extension-builder workflow in the VillageSQL Skills plugin, listed in the Claude marketplace, includes final documentation generation for the extension it builds for VillageSQL (MySQL with extensions). The documentation includes a README, a TESTING guide, known limitations with upstream issue drafts, and a structured closing summary. The listing describes the upstream issues as drafts, produced together with the known limitations they accompany.